Instead of keeping a conversations table, the assistant-ui quickstart in Anthropic's claude-quickstarts repository asks the Claude Managed Agents API which chats exist. It calls `client.beta.sessions.list()`, keeps the sessions whose `metadata` tag marks them as its own, and uses each session id directly as the thread id. Archiving from the dropdown calls `sessions.archive()`, and deleting calls `sessions.delete()`. The code that feeds this list to the sidebar is a `RemoteThreadListAdapter` in `lib/managed-agents/session-list-adapter.ts`.